A developer at a nonprofit is moving a grant-report generator out of a tutorial notebook and into his own script. He sees a long header string in the example and wants to know what each piece is for before he copies it.

The Claude Skills Cookbook, in Anthropic's anthropics/claude-cookbooks repository, explains it. Skills are packages of instructions, code and resources that Claude loads for specific tasks, and according to the cookbook they require three beta headers:

- `code-execution-2025-08-25` enables code execution for Skills.
- `files-api-2025-04-14` is required for downloading generated files.
- `skills-2025-10-02` enables the Skills feature.

The cookbook lists all three as required, so he keeps all three. They are sent together as the value of the `anthropic-beta` header:

```python
"anthropic-beta": "code-execution-2025-08-25,files-api-2025-04-14,skills-2025-10-02"
```